**Fields on a member of a Compliance API group**

List Compliance Group Members (`GET /v1/compliance/groups/{group_id}/members`) in the Claude Compliance API returns records that include `user_id`, `email`, `created_at` and `updated_at`, as in this example:

```json
{
  "user_id": "user_01WxYzAbCdEfGhJkMnPqRsTu",
  "email": "priya@example.com",
  "created_at": "2025-06-01T10:00:00Z",
  "updated_at": "2025-06-15T14:30:00Z"
}
```

A member's full name is obtained elsewhere. Look the person up in the organization users list, whose records carry `full_name` next to the `user_...` ID.